**Which geo settings a Workspace gets when none are chosen**

A Workspace created through the Claude API with no geographic settings stores its data in the `"us"` region, permits every inference geo, and applies `"global"` to inference requests that name no geo. In field terms, those results are `workspace_geo: "us"`, `allowed_inference_geos: "unrestricted"` and `default_inference_geo: "global"`. They are the defaults that `POST /v1/organizations/workspaces` fills in when the body has no `data_residency` parameter, as here:

```json
{"name": "Prototypes"}
```